Fatima, an IT administrator at a university lab, wants an automated job to receive administrator-level access to the lab's Anthropic organization, and she plans to grant it through her infrastructure code.

The permissions of minted tokens come from the required `oauth_scope` argument of `anthropic_federation_rule`, the resource in the Anthropic Terraform provider (public beta) that binds an external OIDC identity to Anthropic. The argument is a string of space-separated OAuth scopes:

```terraform
oauth_scope = "workspace:developer"
```

What she can put there depends on how she is signed in. OAuth callers may set only `workspace:developer` or `workspace:inference`. Other scopes, such as `org:admin`, require a Console session. As an OAuth caller, Fatima is limited to the two workspace scopes, and she needs a Console session to set `org:admin`.